**Reusing a workflow inside the current conversation**

You may have a prompt or a multi-step routine that you use repeatedly in Claude Code and want carried out within the context of the conversation you are already having. Defining a subagent would move that work into an isolated context, which is not what this need calls for. The Claude Code feature to consider for reusable, in-conversation prompts and workflows is Skills.